Access Transparency enrollment gives an organization a class of events that Anthropic's Compliance API returns through the Activity Feed, its record of organization-wide activity. Turning the Compliance API off blocks reading these events without stopping their recording. After the API is switched on again, the Activity Feed returns the Access Transparency events, including those from the off period. This applies only to enrolled organizations, and other new activity from the off period isn't recorded at all.